A landscaping firm tracks its assistants in a spreadsheet: what each one is for, which branch owns it and which know-how about pruning or irrigation it should draw on. The sheet is always out of date.

All three columns have a home on the agent itself in Claude Managed Agents, a beta feature with the header `managed-agents-2026-04-01`. The `skills` field attaches Skills, which supply domain-specific context with progressive disclosure, and suits the pruning and irrigation knowledge. The `description` field says what the agent does, for example "Drafts seasonal maintenance plans". The `metadata` field stores arbitrary key-value pairs for your own tracking, such as a `branch` key with the value `north`.

None of the three is required. Left unset, they return as `"skills": []`, `"description": null` and `"metadata": {}`. The C# and Go SDKs capitalize them as `Skills`, `Description` and `Metadata`.